Web fetch and web search stay unavailable in self-hosted Claude Managed Agents until you enable the web tools in the server's settings. Execution belongs to the inference provider, the service answering the server's model calls, where that provider offers the tools. As a result, the server opens no connection of its own for either tool.